Two research runs on the same question gave Tobiah, a product analyst, different summaries, and he wants to see what instructions the agents were actually given each time.

He ran both as dynamic workflows in Claude Code, meaning JavaScript scripts that Claude writes to orchestrate many subagents, so the orchestration exists as a file. Claude Code saves each run's script under the session's directory in `~/.claude/projects/`. The exception is a run that Claude started from a script file's path, for which Claude Code doesn't write that file.

Claude is handed the script's path when a run begins, so Tobiah can simply ask, "Where is the script for this run?" With the path, he can open the file and read what Claude wrote, or diff it against the earlier run's script. If he spots a prompt worth changing, he edits the file and asks Claude to relaunch from his edited version.